**Moving from chat to the Claude API**

Having used Claude only in chat is enough background to begin learning the Claude API. A person in that position can start with material that opens at their very first API call. Claude Academy (academy.claude.com) offers this starting point as part of Build with Claude, its collection on Claude Code, the Claude API, and agents.